Slide decks and Word documents cannot be read inside the transcript view of a hill-climbing eval report. A reviewer checking a pptx or docx that a Claude app wrote gets a download chip from the claude-api skill's full viewer, with no preview in the page. The same fallback covers anything else the viewer does not render. In the `attachments` list, Office documents like these are declared with `"kind":"file"` and a `ref` path relative to the flow root.